**An MCP server rewords a tool mid-conversation**

A developer's request to Claude Opus 5.5 on the Claude API is append-only, yet a connected MCP server changes one tool's description between turns. Earlier thinking blocks can now be invalid, because for an MCP tool list on the Claude API, the fetched version is what's compared, not the request as written. Files sent by URL are likewise judged by their fetched content. The comparison is the prefix check, and code using the MCP connector must pin each server's tool list to avoid failing it.